**I figured the cream-and-serif thing in Claude Opus 4.8 was a website quirk. I'm making a presentation for a photographer's portfolio, so it won't apply, right?**

It applies there too. The default house style of Claude Opus 4.8 appears in slide decks as well as web UIs, so expect warm cream or off-white backgrounds, serif display type, italic word-accents and a terracotta or amber accent on your slides.

For this project that may be welcome. The style reads well for portfolio briefs, and also for editorial and hospitality work, so a photographer's deck is a natural match. It is a poor fit for dashboards, dev tools, fintech, healthcare or enterprise apps, and those briefs need the default overridden with a concrete spec or with options proposed before building.